**We run a batch of chart-description jobs and I don't want to name a Claude model in code. Any model that reads images and does adaptive thinking is fine. Possible?**

Yes. The Models API lets an application select a model by capability at runtime: call list, then filter on the capability flags. Vision is reported as `image_input`, and adaptive thinking sits under `thinking.types.adaptive`. In the Python SDK:

```python
candidates = [
    m.id for m in client.models.list()
    if m.capabilities
    and m.capabilities.image_input.supported
    and m.capabilities.thinking.types.adaptive.supported
]
```

The first condition skips any model whose `capabilities` is `None`. Iterating the result of `client.models.list()` directly auto-paginates, so the filter runs across all models. Each entry in `candidates` is an exact model ID from the API, and your code picks whichever one suits the job.